`assetId` in a TRES Finance rollup rule (a rule that aggregates repetitive sub-transactions) is the asset key, formed as `<platform_lowercase>_<identifier>`. Native tokens use `ethereum_native`, `base_native` or `solana_native`. An ERC-20 token uses its address, so USDC is `ethereum_0xa0b86991c6218b36c1d19d4a2e9eb0ce3606eb48`. The tres-rollup-rules skill of the TRES Finance plugin for Claude Code shows that keys can be looked up with an `asset(key_In: [...])` query:

```graphql
query AssetKeys { asset(key_In: ["ethereum_native"]) { results { key identifier platform symbol name parentPlatform } } }
```